Drone photos of rooftops go into a solar-installation quoting tool, which asks Claude to box each skylight and vent. Drawn on the full-size photo, the boxes are too small and bunch toward the upper left.

The Claude API returns pixel positions in the image Claude actually processes, which is the upload after Claude resizes it to fit the model's native resolution. A large photo shrinks, and the numbers describe the shrunken copy.

Two fixes exist. The more reliable one is to pre-resize: shrink the photo to the size Claude would use before uploading, so coordinates map one-to-one onto the file in hand. The other is to rescale the returned values, here in Python:

```python
x_orig = x * original_width / resized_width
y_orig = y * original_height / resized_height
```

The divisors are the resized dimensions, never the padded ones Claude produces afterward.